Customers of a board-game shop watch an assistant check distributors' stock pages, and the developer wants the typed search terms to appear on screen gradually. A streaming header that looked relevant gets added, along with schema enforcement and sample inputs copied from the shop's custom tools.

The browser use tool (`browser_toolset_20260801`) is a client toolset, an Anthropic-defined bundle of tools that the application executes, and client toolsets don't support these options. The Claude API returns `invalid_request_error` for each of the following:

- `strict: true` on the entry
- `input_examples` on the entry
- a code execution caller in `allowed_callers`
- the `fine-grained-tool-streaming-2025-05-14` beta header on the request

Removing them fixes the rejection. Streaming itself still works, with one limit: each member's `input` arrives whole, as one complete `input_json_delta`. Any gradual typing effect has to be produced by the shop's own interface.